# How to Log Prompts Without Responses in Claude Code Events

By default, Claude Code's OpenTelemetry (OTel) events record how long a prompt or a response is, not what it says. These steps add prompt text to events while leaving Claude's response text out of them.

**1. Set both variables.**

```bash
export OTEL_LOG_USER_PROMPTS=1
export OTEL_LOG_ASSISTANT_RESPONSES=0
```

The second line is required for this goal. When `OTEL_LOG_ASSISTANT_RESPONSES` is unset, Claude Code falls back to `OTEL_LOG_USER_PROMPTS`, so enabling prompts alone also enables response text. Response text goes only to the OTel endpoint you configure, never to Anthropic.

**2. Find the text.** Each `user_prompt` event carries it twice, in `prompt` and in `prompt_text`. With tracing on, the `claude_code.interaction` span holds it as well, in a `user_prompt` attribute.

**3. Remove it where a pipeline doesn't need it.** An OpenTelemetry Collector `attributes` processor can delete the event's two attributes, and it acts only in the pipelines that list it:

```yaml
processors:
  attributes/drop-prompt-text:
    actions:
      - key: prompt
        action: delete
      - key: prompt_text
        action: delete
```

**4. Check whether detailed beta tracing is on.** In that tracing mode, `OTEL_LOG_USER_PROMPTS=1` reaches further. Spans carry the new user messages, tool results and system reminders sent with each request, along with system prompt text and model output, and the `claude_code.system_prompt` event carries the complete system prompt. Setting `OTEL_LOG_ASSISTANT_RESPONSES=0` doesn't remove model output from the `claude_code.llm_request` span, because its `response.model_output` attribute follows `OTEL_LOG_USER_PROMPTS`.